Getting the current wage-and-hour rule after time has passed means asking again, because an earlier answer becomes outdated once a threshold is indexed or the law moves. Many such rules index or change year over year, according to the skill's own jurisdiction note. Monitoring past answers for those changes is listed among the things that `wage-hour-qa` does not do. That skill is found in the employment-legal plugin of Anthropic's claude-for-legal repository on GitHub.